**Should our MDM profile still contain `inferenceProvider` after moving to a bootstrap server?**

*I'm sure Claude Desktop needs the inference provider in the MDM profile or it won't know where to send requests. We're switching to a bootstrap server now. Do I keep it in the profile?*

You can leave it out. With a bootstrap deployment, Claude Desktop gets `inferenceProvider` from the JSON response of your bootstrap server, the HTTPS endpoint that authenticates each user and returns that user's configuration. The MDM profile's job is to point at the server with `bootstrapUrl`, plus `bootstrapOidc` if you use a separate identity provider.

Do make sure the response includes the provider. A key that the server is permitted to set isn't inherited from MDM, and Claude Desktop treats it as unset when the response omits it.